**Q: Profiles created, IDs being sent. Done?**

Not yet. Creating a Claude API user profile for each end customer (a customer who uses Claude through your product or platform) and sending its ID on every request you make for them is the first setup step. The second step is verification: check that your end customers' requests actually carry a user profile ID. The ID is what lets Anthropic tell one customer's traffic apart from the rest of your organization's traffic. A third step applies if you offer end customers zero data retention (ZDR) in promptable offerings on certain models. In that case you accept terms covering their traffic, check which customers are eligible, and split your traffic into workspaces.